# Install records that a Claude Code version cannot read

Claude Code keeps its list of installed plugins in `installed_plugins.json`, with records stored under plugin ids. A record can be valid JSON and sit under a valid id, yet contain fields that the running version can't parse. The most likely author of such a record is another version of Claude Code, perhaps a newer one. The running version then reports:

```text
installed_plugins.json holds a record under "<id>" that this version of Claude Code cannot read
```

The wording adapts to the situation. With several such records it says `holds records under`. When the whole file declares a format unknown to this version, it reads `installed_plugins.json is in a format (version <N>) that this version of Claude Code does not know`.

Commands react differently. `claude plugin list` shows the text as a `Note:`. The commands `claude plugin install`, `uninstall` and `update` refuse to act, and put `Plugin "<name>" was not installed:`, `Plugin "<name>" was not uninstalled:` or `Plugin "<name>" was not updated:` in front of the same text. As long as the record is present, this version leaves the file unwritten, so the record isn't lost.

Three remedies exist, to be tried in this order:

1. Run `claude update` to update Claude Code.
2. If updating isn't possible, use the version of Claude Code that wrote the record to uninstall the named plugin.
3. If neither step helps, edit `installed_plugins.json` by hand to delete the record, and afterwards restart Claude Code or run `/reload-plugins`.